DuckDB Skills is a plugin for Claude Code. Its maker is the DuckDB Foundation, and it appears in the Claude plugin marketplace on claude.com, at https://claude.com/marketplace/plugins/duckdb-skills. The listing describes the plugin's contents as "DuckDB-powered skills for Claude Code," meaning that the abilities it adds to Claude Code are built on DuckDB. The listing page also links to the plugin's source.